**Code review question. A PR implements `/plan` by loading a second system prompt and a second tool list mid-session. We run Claude Sonnet 5.5. Approve?**

Request changes. Claude Sonnet 5.5 has preserved thinking: the Claude API records the `system` prompt and the set of `tools` in each `thinking` block's `signature` and requires them to match on replay. Swapping either one in place when a mode starts is an edit, so earlier reasoning is dropped or the request fails.

Ask for two replacements. For tools, withdraw the ones that plan mode shouldn't have with `tool_removal`, and offer them again with `tool_addition` when the mode ends. For instructions, leave the system prompt alone and deliver the mode's rules as an appended message. A read-only mode gets the same treatment.